The codebase of an accounting product follows a strict convention, so the class that finds invoices is called `InvoiceLookupHandler`. Its developer would like Claude to see the shorter `find_invoice` and is about to rename the class to get there.

No rename is needed. The Anthropic Java SDK normally names a tool, a function that Claude can ask the app to run, after the class's simple name converted to snake case, which here gives `invoice_lookup_handler`. Annotating the class with `@JsonTypeName` overrides that, and the SDK uses the value exactly as written, with no conversion.

```java
@JsonTypeName("find_invoice")
@JsonClassDescription("Find an invoice by its number")
static class InvoiceLookupHandler {

    @JsonPropertyDescription("The invoice number")
    public String invoiceNumber;
}
```

After `.addTool(InvoiceLookupHandler.class)` on the beta `MessageCreateParams` builder, the tool's name is `find_invoice`, so the app's dispatch code compares `toolUseBlock.name()` with that string.